The Clerk plugin, as its Claude marketplace listing describes it, gives developers access to up-to-date snippets for the Clerk SDK (software development kit) along with implementation patterns. The listing names three areas that this material covers: sign-in flows, session management and route protection. Developers reach the snippets and patterns through Claude while adding Clerk authentication to an app.